**Q: New to Zoom's co-browsing tool. How do I tell it which form fields the support agent shouldn't see?**

You configure privacy masking with a `piiMask` object in the Zoom Cobrowse SDK settings. The customer support co-browsing guide in the partner-built Zoom plugin (`anthropics/knowledge-work-plugins`) gives this example for hiding sensitive customer data from the agent:

```javascript
const settings = {
  piiMask: {
    maskType: "custom_input",
    maskCssSelectors: ".pii-mask, .sensitive, [data-private]",
    maskHTMLAttributes: "data-private=true"
  }
};
```

Three properties are set. `maskType` is `"custom_input"`. `maskCssSelectors` holds a comma-separated list of CSS selectors, here the `.pii-mask` and `.sensitive` classes plus the `[data-private]` attribute selector. `maskHTMLAttributes` is `"data-private=true"`. On the guide's customer page, a `settings` object containing `piiMask` is the first argument passed to `ZoomCobrowseSDK.init`.